The noise floor of a lever (the thing being changed each round) is reached, in `/claude-api hillclimb` for a Claude-powered app, when chance moves the eval as much as the edits do. The test puts two quantities side by side: pass/fail flips between runs of identical code, and the score delta from one round to the next. Flips as large as the delta mean the remaining movement is variance. The response is to report best-so-far and offer more reps (repeated runs) or a different target.